Before a developer can produce the JWT (JSON Web Token) signature that authenticates a user joining a meeting through the Zoom Meeting SDK, two things have to be in place. Code running on a server is needed to do the generating, and so is a pair of credentials, the Meeting SDK Key and Secret. Those credentials come from marketplace.zoom.us, the Zoom Marketplace, which requires signing in. Both prerequisites are named in the Meeting SDK authorization reference of the Zoom plugin in Anthropic's knowledge-work-plugins repository.